**Q: What exactly did Claude.ai's old OAuth discovery fallback do for MCP servers before it was removed?**

A: Before January 8, 2026, the fallback came into play when Claude.ai connected to a Model Context Protocol (MCP) server that required OAuth authentication and discovery of Protected Resource Metadata (PRM) failed. Claude.ai then attempted path-aware authorization server metadata discovery, appending the MCP server's path to `/.well-known/oauth-authorization-server`.

For a server whose path was `/v1/mcp`, the resulting address was:

```
/.well-known/oauth-authorization-server/v1/mcp
```

A draft deprecation announcement in Anthropic's anthropics/claude-ai-mcp repository describes this earlier behavior and says that the path-aware fallback has been removed. Claude.ai no longer makes that attempt for servers lacking PRM.